**Security is done on my in-meeting Zoom App. Submitting to the Zoom Marketplace is the last thing on the publishing list, right? Anything else first?**

Right, "Submit to Zoom Marketplace" is the final item on the App Publishing Checklist in the partner-built Zoom plugin's in-meeting apps guide (anthropics/knowledge-work-plugins). Three items outside security come before it. The checklist asks for error handling on all SDK calls, meaning calls to the Zoom Apps SDK such as `zoomSdk.config()` or `zoomSdk.getMeetingContext()`. It also asks for a browser preview fallback UI and for the app to have been tested on multiple screen sizes.